**Q: I've uploaded my file with the Files API and have its ID. How do I get it into the sandbox where Claude runs code?**

Three pieces go into one `client.messages.create` call in the Anthropic Python SDK: the Files API beta header, the code execution tool, and a `container_upload` block next to your question. The Claude Cookbook's cost optimization guide (August 9, 2026) did it like this, where `uploaded` is the result of `client.beta.files.upload`, `MODEL` is your model ID and `QUESTION` is your prompt text:

```python
r = client.messages.create(
    model=MODEL,
    max_tokens=2048,
    extra_headers={"anthropic-beta": "files-api-2025-04-14"},
    tools=[{"type": "code_execution_20260120", "name": "code_execution"}],
    messages=[{
        "role": "user",
        "content": [
            {"type": "container_upload", "file_id": uploaded.id},
            {"type": "text", "text": QUESTION},
        ],
    }],
)
```

Claude can then run pandas on the mounted file instead of reading it in context.